An Outlook add-in attaches to a mailbox instead of a computer, which is why a self-install of Claude for Outlook depends on the Microsoft account in use on the listing page. When the install button has no effect, or simply brings back the same page, the first fix is to sign in there with the Microsoft account used in Outlook and press "Get it now" once more. If it still fails, the organization may restrict who can install Outlook add-ins.